The geographic region where model inference runs for a Claude Managed Agents agent can come from two places. An agent with no region of its own has its requests fall through to `default_inference_geo` on the workspace. The agent-level value is a String that Terraform reads as `model.inference_geo` through the Anthropic provider's `anthropic_beta_agent` data source.

```hcl
output "agent_region" {
  value = data.anthropic_beta_agent.lookup.model.inference_geo
}
```